**Silence, repetition, and stray fields in browser event reports**

With no event to report after a browser action, leave the event list out, or leave out the entire `browser_state` block where it's optional; `[]` is not accepted. When there are events, don't describe the same download twice in one block, and don't add a field such as `error` to a `download_completed` entry, whose type doesn't declare it. The Claude API returns `invalid_request_error` for these mistakes in `state_changes`, part of the browser use tool (`browser_toolset_20260801`).